`stop_reason: "refusal"` marks a request that Claude declined, and streaming code built on the Anthropic SDK should keep a handler for it. Registering the SDK's refusal-fallback middleware, the opt-in interceptor that resends declined `client.beta.messages` requests to a fallback model, doesn't remove that need. For a streaming request, the middleware can return the refusal to the caller and skip the resend. An unused fallback model doesn't change this: the refusal can come through while a fallback model remains.